**Predicting a 400 when turning thinking off**

A Claude API request that turns thinking off may fail because the model refuses that thinking type, or for some other cause like an effort level not allowed while thinking is off. The beta `GET /v1/models` response predicts the first case only: a false flag matches exactly a 400 for sending that type. Models with no thinking support report true for `disabled`. The flags to read are `capabilities.thinking.types.disabled` and `capabilities.thinking.types.between_tools`.